An internal spreadsheet at a code-review startup tracks which customers have special Anthropic access. Account managers fill it in from customer emails, and it drifts out of date.

The Claude API holds this information on the user profile, the record a platform creates for each end customer. Retrieve the profile and read `programs`, which the C# and Go SDKs spell `Programs`. The field contains one key per Anthropic program. Two examples are `cyber` and `efs`, the second standing for Enterprise Frontier Safeguards. In C# and Go these are `Cyber` and `Efs`.

All user profiles carry all the keys, so the presence of `efs` says nothing about whether the program applies. The startup's code has to read the value, which is either `null` or an object with a `status`. Only `active` means the program applies to that profile.